A developer at a furniture retailer has saved the company's tone-of-voice rules where the ticket-reply assistant can reach them in any conversation. Claude now asks to read that file, and the developer is unsure whether to send raw text or something more structured.

The request comes from the memory tool on Claude Platform, which works on all Claude 4 and later models, as a `view` command with a file path. The application reads the file and returns it in a `tool_result`. Anthropic's example formats it this way:

```json
{
  "type": "tool_result",
  "tool_use_id": "toolu_01D5E6F7G8H9I0J1K2L3M4N5",
  "content": "Here's the content of /memories/customer_service_guidelines.xml with line numbers:\n     1\t<guidelines>\n     2\t<addressing_customers>\n     3\t- Always address customers by their first name\n     4\t- Use empathetic language\n..."
}
```

The opening sentence names the file. After it come the file's lines, each preceded by a space-padded line number and a tab.